Placing a Zoom meeting in one particular region of a web page, controlling its position and size, writing calls with async/await on Promises, or working inside a React, Vue or Angular application all point to the same choice. The `zoom-meeting-sdk-web` skill, part of the partner-built Zoom plugin, directs each of these needs to Component View of the Zoom Meeting SDK for Web rather than to the full-page Client View.